**Allowing traffic by group instead of by address range (Claude apps gateway on AWS)**

An address range appears in just one ingress rule of the worked AWS example for Claude apps gateway: the load balancer accepts port 443 from your corporate network, given as `--cidr <your-corporate-cidr>`. The other two hops identify their caller by the previous security group in the chain, which is what `--source-group` does. For instance, Postgres admits only the gateway's group:

```bash
aws ec2 authorize-security-group-ingress --group-id "$DB_SG" \
  --protocol tcp --port 5432 --source-group "$GW_SG"
```

The gateway's port 8080 rule points at the load balancer group `$ALB_SG` the same way. Choosing EKS for compute leaves both the load balancer group and the gateway group (`$ALB_SG`, `$GW_SG`) unused.